**Java MCP SDK 0.17.1 and Claude Code's elicitation capability**

Java MCP SDK 0.17.1 is the version to upgrade to, or past, when a Model Context Protocol (MCP) server rejects Claude Code's elicitation capability. Versions 0.11.0 through 0.17.0 can't parse the `form` and `url` elicitation modes that Claude Code declares in its handshake. Moving to Spring AI 1.0.7+ or 1.1.6+, the releases named in Claude Code's error message, also fixes it. Upgrading is one of two options; the other is the `bareElicitationCapability` configuration field, available from Claude Code v2.1.281.